Denise teaches fourth grade, and her principal has asked her to lead a staff meeting on AI because she is "the one who uses it." She has her own habits with these tools but has never taught adults, and she does not want to hand the job to an outside consultant who has never run a classroom.

The Claude Academy course AI Fluency for pK-12 Train the Trainer was made for her position. It prepares pK–12 educators to lead AI fluency training for their colleagues. The point of the format is that educators can guide this transition in their own schools and districts, on their own terms. Denise can take the course, pick up its ready-to-run workshop kit, and lead the session for her staff herself.